"Can we just switch on the faster setting?" asks the lead of a team whose hotel-concierge assistant runs on the Claude API. She means fast mode, the `speed` field on a request, which runs the same model with faster output for more money.

Whether it suits the assistant depends on details that should be read from the current Fast Mode documentation:

- **What it speeds up**, to compare with the wait that guests complain about.
- **How it is rate-limited**, and whether fast and standard speed share cached prefixes. If they don't, falling back to standard speed on a 429 also means a cold prompt cache.
- **What the price multiplier applies to**, so the added cost can be estimated.
- **What it can't be combined with**, checked against the features the assistant already uses.

If nothing there rules it out, the team measures fast mode on real concierge requests.